**Q: I switched off an org skill in Claude and it vanished from my sidebar. Did I delete it for good?**

No, nothing is lost. On Claude Team and Enterprise plans, organization skills (those published to your organization or provisioned by your owner) are installed from the organization's directory. Toggling one of them off removes it from your sidebar, but the skill remains in the directory, so you can re-enable it later.

To find it again, open Cowork, click "Customize" in the left sidebar (or "Explore" in the new look), click the "+" button to open the directory, and look under the Skills tab.